An engineering manager remembers that his team sketched an architecture on a Zoom whiteboard, but he has neither the link nor its identifier. He wants a reliable order of steps for finding the board and retrieving it.

The `zoom-mcp/whiteboard` skill in the partner-built Zoom plugin in anthropics/knowledge-work-plugins lays out a three-step read workflow for Zoom's Whiteboard MCP server:

1. Use a user OAuth token with the Whiteboard read scopes, which are `whiteboard:read:list_whiteboards` and `whiteboard:read:whiteboard`.
2. Call `list_whiteboards` to discover the accessible whiteboards and confirm the correct `whiteboard_id`.
3. Call `get_a_whiteboard` with that `whiteboard_id`.

Listing comes before retrieval because it supplies the identifier he lacks and confirms that it is the right one. User OAuth comes first because the skill reports it as the verified working path for both tools.